Choosing a Claude API credential for the beta `anthropics/anthropic` Terraform provider depends on where Terraform runs. An API key is the last resort, to be used only after the two better options are ruled out. In a pipeline, the better option is a Workload Identity Federation profile. A developer running Terraform by hand in a terminal should sign in with Anthropic's `ant` command-line tool, using the command `ant auth login`.